**Finishing an MCP tool call through the browser**

Some tool calls can finish only after the user acts on a web page. The Model Context Protocol (MCP) server replies to the first `tools/call` with an `InputRequiredResult` carrying an `elicitation/create` request plus a `requestState` that encodes the URL info. With the user's consent, the client opens the page and repeats `tools/call` under a new id, attaching the accept response and that `requestState`. From it the server discovers the URL info, then either blocks until fulfilment or issues another `InputRequiredResult`; the result follows once the browser reports completion. Specification 2026-07-28 defines this as the URL mode elicitation flow.